**Swapping only the model isn't enough for a Bedrock desktop agent**

An Amazon Bedrock agent that operates a computer through Claude Opus 5.5 may define its tool as `computer_20251124`. Pointing that agent at Claude Opus 5.6 with the same definition produces a 400 error, because the newer model rejects the tool. The agent loop has to be updated, and the tool has to give way to the toolset named `computer_toolset_20260801`.